A developer building a sales dashboard sees a recording tool listed in her MCP client as `zoom-mcp:recordings_list`, while a teammate's notes call it `recordings_list`. She wants to know which name is real before she writes it into her integration notes.

The Zoom plugin (partner-built/zoom-plugin in the anthropics/knowledge-work-plugins GitHub repository) settles this in its tool reference: raw server tool names are authoritative. Some MCP clients add a namespace in the UI, which produces labels like `zoom-mcp:recordings_list` or `zoom-docs-mcp:create_file_with_content`. The underlying tools are `recordings_list` and `create_file_with_content`.

That reference covers the plugin's bundled Zoom MCP servers and draws on the documented and observed tool surfaces of two endpoints:

```
https://mcp-us.zoom.us/mcp/zoom/streamable
https://mcp.zoom.us/mcp/docs/streamable
```